A language tutor in Lisbon, Inês prepares lessons with Claude Free. She knows her data may be processed in another country and is curious whether anyone besides Anthropic has judged the destination's privacy standards to be good enough.

For some transfers, the answer is an adequacy decision. Anthropic uses adequacy decisions as one way to protect data that moves outside the EEA or the UK: these are transfers to countries recognized by the European Commission as having adequate data protection standards. The recognition comes from the Commission. This safeguard applies to Anthropic's consumer products, such as Claude Free, Pro and Max, and to Claude Code used from accounts on those plans. It is one of two mechanisms that Anthropic names, the other being Standard Contractual Clauses (SCCs) in legal agreements with partners.